A head of engineering complains that the finance notes on his cost center tell him nothing: they repeat that spending went up by some amount, which he can read in the numbers himself. The accountant who prepares them wants a better standard.

The variance-commentary skill, from the month-end-closer plugin in Anthropic's anthropics/financial-services repository, sets one through its Driver column. The Driver is one sentence explaining a line's movement from underlying activity. It explains *why*, not *what*, and it is not a restatement of the number.

The skill illustrates the difference with an example. It prefers "Cloud spend up $1.2M on incremental GPU reservations for the May launch" over "Cloud spend increased $1.2M (18%)." The first names a cause, while the second repeats the amount and percentage that the table's delta columns already show.